How much would it cost to caption a stock-photo library of half a million images? A developer preparing that quote knows the job can run without anyone waiting, and that every request repeats the same long style instructions. Both details could change the total, but his notes hold only base rates.

The Claude Platform Pricing page carries the full price list, with batch discounts and prompt caching rates included:

```
https://platform.claude.com/docs/en/about-claude/pricing
```

On Claude Opus 4.8, base input is $5 per million tokens (MTok) and output is $25 per MTok. Requests through the Batch API get 50% off input and output. With prompt caching, a 5m cache write costs $6.25 per MTok, a 1h write $10 and a cache read $0.50. Cache read prices vary by model, so comparing models means checking each one on the Pricing page.